**Revyl and Revyl Atlas in Claude**

Revyl is a plugin in the Claude marketplace on claude.com. It gives Claude users two things: a way to browse Revyl Atlas, and a way to run live iOS and Android cloud devices without leaving Claude.

Revyl's marketplace listing describes Atlas as a team's shared record of how its software actually behaves. According to the listing, that record is built from what agents and people run on real devices, so both kinds of activity feed it. For an individual app, Atlas offers a map of the app's screens and flows.

Once Revyl is connected, a user can ask Claude for several kinds of information. Claude can list the organization's apps together with their latest builds. It can open the Atlas map for one of those apps, showing its screens and the flows through them. It can also check which device sessions are running.

The plugin has a defined boundary. Building an app is not something it does, and neither is running tests. Both of those jobs stay in the Revyl CLI, Revyl's command-line interface. A team that connects Revyl to Claude can therefore see an app's latest builds through the plugin, while the work of producing builds and running tests continues in the CLI.